Turning `egress.gateway_enabled` to `true` makes a self-hosted Claude Managed Agents server work with the egress gateway, through which sandboxes reach allowed public hosts, and accept vault credentials of type `environment_variable`. The default is `false`. Once enabled, the gateway requires `egress.gateway_key_file`, `egress.ca_cert_file`, and `egress.gateway_proxy_address`, none of which has a default. Every other egress gateway setting is valid only alongside `egress.gateway_enabled: true`; if one is present while the gateway is off, the server won't start.